**`/ship` sets no upstream branch**

Claude Code's `/ship` opens a pull request without setting an upstream for the branch, so `git pull` or `git push` can ask you for one. Name the remote and the branch in the command instead:

```bash
git push origin <branch>
```

Setting an upstream changes git's settings, and that change ends a running watch, which is Claude's ongoing work on the pull request from your session.